A lumped hours total hides how much was setup and how much was run time, so it must not be spread again over another quantity. The handling is to declare the split unknown, do the quantity-break math from the highest-ranked rung of the hours ladder where setup and run are separated, and display the lumped number next to it at its original quantity. Keeping the two kinds of hours apart on every rung is a rule of `quote-build`, the quoting skill in Anthropic's Claude for Manufacturing plugin.